**The `analytics-usage-cost-2026-08-24` beta header**

`analytics-usage-cost-2026-08-24` is the beta header for Usage and Cost Analytics API reports that include chat and session tags. Those tags label work outside claude.ai projects, in chats and in Claude Code and Cowork sessions, and the reports count it along with projects. The feature's status is beta, and it is offered to eligible Claude Enterprise organizations.